**`--method tools/call` in the MCP Inspector's command line**

The option `--method tools/call` tells the MCP Inspector, running on the command line with `--cli`, to call a tool on an MCP server. `--tool-name` names the tool, and each input gets its own `--tool-arg`. This example calls `find_available_rooms` on a Python server, asking for a room for six people at 10 a.m. on March 2, 2027:

```bash
npx @modelcontextprotocol/inspector --cli python path/to/server.py \
  --method tools/call --tool-name find_available_rooms \
  --tool-arg day=2027-03-02 --tool-arg hour=10 --tool-arg people=6
```

The Inspector prints what the server sends back.